**One name, two identifiers: channels and workspaces in the Claude Tag API**

A Slack channel known to the Claude Tag API (beta, for Claude Enterprise organizations only) has two identifiers: the one Slack assigned and the `id` that the API issued. A Slack workspace has the same pair. The names `slack_channel_id` and `slack_workspace_id` refer to either one, and position decides which. As query parameters they take Slack's own IDs. Inside a request body or a response they hold the API's IDs, prefixed `slch_` for channels and `slws_` for workspaces. When a body or response includes Slack's own IDs, they sit under `slack`, as `slack.channel_id` and `slack.workspace_id`.

An API-issued `id` fails in one of two ways. A value that isn't a valid identifier of its kind produces `400`. A valid channel or workspace ID that matches none of your organization's produces `404`.

The spelling of these names and the path to the endpoints vary by SDK language:

| Language | Endpoints under | Channel name | Workspace name |
| --- | --- | --- | --- |
| Java | `client.beta().organization().claudeTag()` | `slackChannelId` | `slackWorkspaceId` |
| PHP | `$client->beta->organization->claudeTag` | `slackChannelID` | `slackWorkspaceID` |
| C#, Go | `client.Beta.Organization.ClaudeTag` | `SlackChannelID` | `SlackWorkspaceID` |

The remaining entry points are `client.beta.organization.claude_tag` by default (as in Python), `client.beta.organization.claudeTag` in TypeScript, `client.beta().organization().claude_tag()` in Rust, and `ant beta:organization:claude-tag` in the `ant` CLI. The SDK and the CLI add the `anthropic-version` and `anthropic-beta` headers without any work from the caller, and the two meanings stay the same in every language.